Active (latest) is the status of Claude Fable 5.2, Anthropic's model for demanding reasoning and long-horizon agentic work, called as `claude-fable-5-2` on the Claude API. Anthropic released it on November 9, 2026. Its retirement is stated as not sooner than November 9, 2027, which sets an earliest possible date rather than a scheduled one.